Lars, who maintains tooling for an architecture firm, copied a Zoom recording link out of a webhook message into his script as a plain request, and now wonders whether the link is enough by itself to fetch the file.

It is not. The Recording & Transcription guide in the Zoom plugin, a partner-built Claude plugin in Anthropic's knowledge-work-plugins repository, notes in its example that the "Download URL requires authentication." For that reason, the guide's examples send an `Authorization` header with a Bearer token whenever they request a file's `download_url`, for recordings and transcripts alike. The transcript download looks like this:

```javascript
const response = await axios.get(file.download_url, {
  headers: { 'Authorization': `Bearer ${accessToken}` }
});
```

Lars adds the same `Authorization: Bearer ${accessToken}` header to his request for each entry in `recording_files`.